# The agent object returned by Create Agent on Amazon Bedrock

When `POST /anthropic/v1/agents` succeeds in the Claude Managed Agents beta on Amazon Bedrock, the 200 response is an object marked `"type": "agent"`. Its other fields fall into three groups.

| Group | Fields |
|---|---|
| Identity | `id` (for example `agent_011CZkYpogX7uDKUyvBTophP`), `name`, `description`, `resource_arn`, `metadata` |
| Configuration | `model`, `system`, `tools`, `skills`, `mcp_servers`, `multiagent`, `execution_identity` |
| History | `version`, `created_at`, `updated_at`, `archived_at`, `created_by` |

## History

`version` is an int32 holding the agent's current version. A new agent has version 1, and the number goes up when an update changes the agent. `updated_at` is a date-time tied to that version: it records when the version was written. `created_at` marks the creation of version 1 and is identical on every version.

## Expanded configuration

The response can be fuller than the request. In Anthropic's example, the request gives `model` as the plain string `us.anthropic.claude-sonnet-5-5`, and the response holds an object:

```json
"model": {
  "id": "us.anthropic.claude-sonnet-5-5",
  "effort": {"type": "low"},
  "inference_geo": "inference_geo",
  "speed": "standard"
}
```

Tools come back with every default filled in. Both toolsets in the example response, `agent_toolset_20260401` for built-in tools and `mcp_toolset` for tools from an MCP server, have a `configs` array and a `default_config` containing `enabled` and `permission_policy`:

```json
{
  "configs": [],
  "default_config": {"enabled": true, "permission_policy": {"type": "always_ask"}},
  "mcp_server_name": "example-mcp",
  "type": "mcp_toolset"
}
```

The value `example-mcp` links this toolset to its server. It equals the `name` of an `mcp_servers` entry of type `aws_agentcore_gateway`, which is a connection through an Amazon Bedrock AgentCore gateway.